# Worked example: three members, one denial

Three members of a Claude Enterprise organization have each asked for the same connector from the connector directory. An administrator decides against it and uses the Claude API's Connectors API, which is in beta, needs the header `anthropic-beta: ce-connectors-2026-09-16`, and is closed to Claude Platform (Claude Console) organizations and to organizations with HIPAA readiness enabled.

**How many calls?** One. The three asks are gathered into a single Connector Request, a `BetaConnectorRequest` object covering what current members requested for that connector. It lacks an ID of its own, so the administrator addresses it by `directory_connector.id`:

```
POST /v1/organizations/connector_requests/{directory_connector_id}/deny
```

All three waiting members are denied by this call.

**Who is recorded as deciding?** The API key that made the call is used as `resolved_by`. The denial gets one new `resolution_id`, not one per member.

**What comes back?** A `200` response with `type` set to `connector_request` and these fields:

- `status` and `blocked`
- `resolution_id`, `resolved_at` and `resolved_by`
- `created_at` and `latest_requested_at`
- `connector_id`
- `directory_connector`, containing `id`, `name`, `description`, `type`, `url` and `directory_url`

**What do the three members notice?** No email goes out to them. Each learns of the denial in claude.ai, which shows the outcome. An administrator who wants the members told by email has to arrange that message outside this call.